A university IT coordinator has been handed an Atlassian service account token and told to make it work for Claude. She knows the standard Jira option can't use it, but she doesn't know where the alternative setup begins.

It begins with a new Claude Tag bundle that holds a connector for the Atlassian gateway, `api.atlassian.com`, the only place Atlassian accepts tokens with scopes, including service account tokens.

1. Go to **Organization settings > Claude Tag > Bundles** and click **Add**.
2. Enter a name such as `Atlassian gateway` and click **Create**. The bundle's page opens.
3. Under **What's in it**, click **Add**, select **Connector**, and select **Custom connector**.

The custom connector form comes next, for the credential, allowed website, and path prefixes. The new bundle applies nowhere until she adds workspaces or channels under **Where it applies**.